A `tool_use` stop reason in a Claude API response does not mean that the content is limited to tool requests, because a text block can accompany the tool use block. The first response from `claude-sonnet-4-6` in the Claude Cookbook's traditional tool calling baseline had two blocks. One was a short explanation of the plan, and the other was a call to `get_team_members`, a mock expense API tool, with an ID starting with `toolu_` and its caller displayed as "model (direct)". The call's input was:

```json
{"department": "engineering"}
```